**I've been planning to tally web fetch calls myself by listening to the event stream of each Claude Managed Agents session. Is there a ready-made counter?**

There is one on the session object. Fetch the session and look inside `usage`, which holds its cumulative usage. Beside the token counts you will find `usage.server_tool_use`, which carries the request counts for web search and web fetch. Because `usage` is cumulative, the figures cover the session so far and not just the latest turn.

For a quick look from a terminal, the `ant` CLI retrieves the session by its ID:

```sh
ant beta:sessions retrieve --session-id "$SID"
```

The same `usage` object also reports `list_cost` and `active_seconds`.